# Who Does What in Claude via AWS AI Factories

Claude via AWS AI Factories is a way for an enterprise to run Claude inside its own data center. Three parties are involved, and Anthropic's Dec 2, 2026 changelog entry gives each a distinct part.

| Party | Role |
|---|---|
| The enterprise customer | It provides the data center space, power, and cooling. |
| AWS | It builds and operates the dedicated deployment in that data center. |
| The Anthropic account team | It is the contact for asking about running Claude in one's own data center. |

The first two rows divide the work on site. The customer does not build or operate the deployment, since both of those tasks belong to AWS. In turn, the space, power, and cooling come from the customer.

Amazon Bedrock is the route through which Claude is served, and in this arrangement that serving takes place inside the AWS AI Factory. All inference, meaning the processing in which Claude turns inputs into outputs, runs on AI infrastructure in the customer's own data center. As a result, inputs and outputs stay on premises.

One condition applies to the whole arrangement: Claude via AWS AI Factories is available in approved geographies. Enterprises interested in it are directed to the party in the third row, their Anthropic account team.